**What an old verifier release does with newer log entries**

Running an outdated `axt-verify` against Anthropic's beta Access Transparency transparency log can fail a whole class of events with exit status `1`. Each report says the inclusion proof does not reproduce the signed root hash. The affected entries commit to a field set that the release cannot rebuild. That field set is named by the entry's first byte, the leaf version. Mixed versions in one log need no per-event bookkeeping, only a release able to rebuild the newest one written.